# The Learning output style in Claude Code

An output style in Claude Code is a set of instructions that shapes Claude's role, tone, and response format for a whole session. Learning, one of the built-in styles, suits a person who wants hands-on coding practice while the task still gets done.

Learning includes the same `Insight` blocks as the Explanatory style, which are short notes explaining the choices behind the code. It also divides the labor. Routine implementation stays with Claude, and a few lines are left for you wherever a real design decision appears. Error handling, the choice of a data structure, and business logic with more than one valid approach are typical examples.

The handoff follows a set pattern:

1. Claude places a `TODO(human)` comment in the file where your code belongs.
2. It sends a request headed "Learn by Doing" with three parts: **Context** describes what is already built, **Your Task** says what to write, and **Guidance** lists what to weigh.
3. It stops and waits.
4. You write the code at the comment and tell Claude that you're done.
5. Claude gives one `Insight` about your code and carries on with the task.

To try the style, name it in the `/output-style` command:

```text
/output-style learning
```

Typing `/output-style` alone shows the styles that you can pick, with the current one marked. A switch made in the middle of a session takes effect with your next message. Before Claude Code v2.1.251, the new style applied only after you ran `/clear` or started a new session.